To add peering phone numbers through the Zoom Number Management API, send POST to `/number_management/peering_numbers` (operation ID `addPeeringPhoneNumbers`). On that path, PATCH updates them (`updatePeeringPhoneNumbers`), DELETE removes them (`deletePeeringPhoneNumbers`) and GET lists them (`listPeeringPhoneNumbers`). The list for a provider has a separate path, with the operation ID `Listpeeringphonenumbersforprovider`:

```
GET /number_management/carrier/peering_numbers
```

The Zoom plugin's endpoint inventory files all five under the Cloud Peering Provider Exchange tag.